**Preferred fix for "Refusing to send credentials to non-https token endpoint"**

`Refusing to send credentials to non-https token endpoint` in Claude Code is best resolved by serving the MCP server's OAuth token endpoint over HTTPS. One way to do it has two parts: put the server behind a reverse proxy or tunnel that terminates TLS, and configure the server to advertise the `https://` address. This is preferred over starting Claude Code with `MCP_SDK_GENERATION=v1`, under which credentials can cross the network unencrypted.